**Q: My Claude Code Security Reviewer workflow isn't behaving the way I expected and I'm not sure where to turn. How do I get help?**

The README of anthropics/claude-code-security-review names two routes for issues or questions about this GitHub Action. One is to open an issue in the anthropics/claude-code-security-review repository itself. The other is to check the GitHub Actions logs for debugging information, and the README links to GitHub's documentation on viewing workflow run history for that purpose. If the security review ran on a pull request and something looks wrong, the logs of that workflow run are where to look for debugging information.